An internal Git server often has a name that points to a private address. Listing that name as an allowed host isn't the whole setup in self-hosted Claude Managed Agents. Provided the DNS records for the name are under your control, you enter the hostname a second time, leaving off any port, in `git.private_hostnames`. Its entry in `git.allowed_hostnames` stays where it is. Names whose records belong to someone else are handled by IP address instead.